Water-chemistry plots at a public aquarium are read by Claude Opus 5.5 at `low` effort, and the developer plans to lift accuracy by putting a stronger model on call. The matching feature is the Claude Managed Agents advisor, a second model that the executor (the model doing the task) can consult. Configuring one does not mean it gets used.

In Anthropic's September 20, 2026 runs on the Chartography chart-reading benchmark, Claude Opus 5.5 at `low` consulted its Claude Fable 5.1 advisor on 1 of 300 tasks. Its three advisor runs scored 59, 63 and 63, below its three solo runs of 70, 68 and 68. Those runs had server-side fallback off and a safety classifier judging every tool call. The aquarium developer should run the plots with and without the advisor, then compare consult counts and scores before keeping it.